**Did the user approve the payment, or did a job just finish?**

Consider an agent that ends its turn before a payment while a slow check is still running. The check completes, and the application passes its output to Claude in a `user` message. Claude may respond with tool calls, or it may end its turn once more. No person said yes in that exchange, so an application that treats the message as consent is mistaken. With async tools on the Claude API, a message carrying late results (delayed `tool_result` blocks) is never counted as approval for a risky tool call.